**Replacing a weekly survey of team leads**

Every Friday, an IT administrator at a logistics company asks team leads which of their Claude chat projects are still in use and types the answers into a spreadsheet. The Claude API can report this directly. Its Get Chat Project Usage endpoint, `GET /v1/organizations/analytics/apps/chat/projects`, returns activity metrics for each chat project in the organization for a given day. The rows come back sorted by project ID. Pagination is cursor-based, meaning that each response includes a `next_page` token for fetching the following batch.

Her company qualifies because it is on a Claude Enterprise plan, and her API key carries the required `read:analytics` scope.

```bash
curl -G https://api.anthropic.com/v1/organizations/analytics/apps/chat/projects \
    -H 'anthropic-version: 2026-10-21' \
    -H "Authorization: Bearer $ANTHROPIC_API_KEY" \
    -d 'date=2026-03-05'
```

The response's `data` array holds the project activity for March 5, 2026.